`litellm_settings`, in a LiteLLM proxy's configuration file, is where a fix for Claude thinking timeouts goes: set `sse_keepalive_ping_interval_seconds` to `15` under it. The setting matters for OpenAI-format routes such as `/chat/completions`, which drop the empty events that the Claude API sends while Claude thinks and can therefore time out during long thinking. It is one of three options, alongside raising the client's timeout and using LiteLLM's `/v1/messages` route.